Elena is the Primary Owner of a clinical research organization's Claude Enterprise account, and her developers are asking to run Claude Code in the cloud. The organization handles protected health information, has a Business Associate Agreement with Anthropic, and already has Zero Data Retention for Claude Code. She plans to try the new setting for a week and roll it back if anyone objects.

That plan can't work. The setting she needs is the unified HIPAA configuration, which lets an Owner turn on cloud sessions, cloud scheduled tasks, and Remote Control. If an organization has Zero Data Retention for Claude Code, applying the unified configuration also ends Zero Data Retention, and this can't be undone. Applying the configuration is itself irreversible. Elena has to settle both questions before she clicks **Apply** at **Organization settings > Data and privacy**.